A contract-review startup serves a law firm that wants its Claude safety data kept in the firm's own cloud bucket. The startup's administrator prefers clicking through a web page to writing scripts. On Claude Platform, this calls for a workspace that uses Enterprise Frontier Safeguards (EFS) and is linked to that one customer, and the Claude Console can create it.

With the Organization Admin role, an approved user profile for the firm and its bucket already registered, she opens the Workspaces page and follows **Create workspace**. She selects:

- **Use this workspace exclusively for one of your customers**
- **Enterprise Frontier Safeguards**
- the firm's bucket, for both storage settings
- any encryption key registered for the firm

The workspace's customer can't be changed or removed afterward, so the next firm needs a different workspace.